**Where do I choose whether my Claude Code sessions in the desktop app show up on my phone?**

That behavior belongs to Remote Control, the feature that lists a local or SSH session from the Claude Desktop Code tab at claude.ai/code and in the Claude apps on devices signed in to your claude.ai account. Open **Settings > Code** or **Settings > Claude Code** and find the dropdown labeled **Use Remote Control from your phone and other devices**. It sets which sessions connect and whether other devices can start one. Your copy of Desktop may show a switch called **Connect new sessions to Remote Control** in place of the dropdown. In that case, turn the switch on or off to decide whether new sessions connect.